**I expose a few resource templates from my MCP server. Is there a place to explain to the model what each one is actually for?**

Use the `description` field. In the Model Context Protocol (MCP) schema version 2026-07-28, a `ResourceTemplate` (the server's template description for resources it offers) has an optional `description` string that says what the template is for. Clients can use that text to improve the LLM's understanding of the available resources, so think of it as a "hint" to the model. It serves a different purpose from `title`, which is the human-readable label for user interfaces.

```json
{
  "uriTemplate": "file:///{path}",
  "name": "Project Files",
  "description": "Access files in the project directory"
}
```